**Keeping the full API response from Claude Code**

When a truncated response isn't enough, Claude Code can write the whole body to disk rather than embed it in the telemetry event. Setting `OTEL_LOG_RAW_API_BODIES=file:<dir>` turns on this file mode, which stores responses as `<dir>/<request_id>.response.json`. The `claude_code.api_response_body` event then has no inline `body` and points to the file through an absolute path in `body_ref`. Take care when comparing sizes between modes, because `body_length` counts UTF-8 bytes for files but UTF-16 code units for inline logging with the value `1`.